**Our deploy smoke test creates a Managed Agents session and passes if the call succeeds. Is that enough to verify the MCP logins?**

It isn't. Claude Managed Agents creates the session successfully even when the attached vault holds an invalid credential for one of the agent's declared MCP (Model Context Protocol) servers. A vault is the credential store that you attach through `vault_ids` at session creation, and a bad entry in it does not make that call fail. Your test would pass with a broken token.

The authentication failure is reported separately, in a `session.error` event that describes what went wrong. Have the smoke test read the session's events and check for that event, instead of relying on the result of the create call.